Before writing any network code, Diego likes to design his database table. He is building an internal tool that registers encryption keys for Claude workspaces and needs to know which columns to store from a successful reply.

The call is Create External Key in the Claude API (`POST /v1/organizations/external_keys`), which creates a config describing a KMS key for his organization. Success is HTTP 200 with an object whose `type` is `"external_key"`. The remaining fields are `id`, `attachment`, `created_at`, `display_name`, `geo`, `provider_config`, `updated_at` and `user_profile_id`.

An example `id` is `ekey_01SDCCSbTxrXDpWc1phhtcfK`. Diego shouldn't require the `ekey_` prefix everywhere, since on Claude Platform on AWS the identifier can be an AWS KMS key's ARN. Two columns need to allow nulls: `display_name` is null if none was set, and `user_profile_id` is null when the key isn't bound to a user profile.